Gareth maintains automation for a media streaming company. His script that adds secrets to a team's Claude setup works, so he copies the line, renames the method to remove an old secret, and leaves the same ID in first position.

That copied argument is the mistake. For Claude Tag bundle credentials in the Anthropic TypeScript SDK, the beta resource `client.beta.organization.claudeTag.bundles.credentials` takes `bundleID` first only in `create` and `list`. The single-credential methods `retrieve` (GET), `update` (POST) and `delete` (DELETE) take `credentialID` as their first positional argument, even though their path, `/v1/organizations/claude_tag/bundles/{bundle_id}/credentials/{credential_id}`, contains both IDs.

```typescript
await client.beta.organization.claudeTag.bundles.credentials.retrieve(credentialID, { ...params });
await client.beta.organization.claudeTag.bundles.credentials.update(credentialID, { ...params });
await client.beta.organization.claudeTag.bundles.credentials.delete(credentialID, { ...params });
```

`retrieve` and `update` return `BetaClaudeTagBundleCredential`, while `delete` returns `BetaClaudeTagDeletedBundleCredential`.